Code with Claude, the developer event series hosted by Anthropic, allocated its in-person seats by application because space was limited. People applied for a seat in San Francisco, London or Tokyo. Once in-person applications had closed, Anthropic said that accepted attendees would be notified by email in early April.